A developer building an internal dashboard wants to colour each Slack option differently depending on whether a team chose it for their own room or it came down from higher up. His first draft treats any non-empty value as the team's choice, which breaks once he asks for resolved values.

The Claude Tag endpoints in Anthropic's beta Organization API provide a field for this. Both Get Slack Channel (`GET /v1/organizations/claude_tag/slack_channels/{id}`) and Get Slack Workspace (`GET /v1/organizations/claude_tag/slack_workspaces/{id}`) return `sources`, which names the settings level that each value comes from. It is there with or without `include_inherited=true`, the option that makes `settings` show what actually applies. For a channel, he should separate the channel's own value from an inherited one by reading its source, not by testing whether the value is null.